The Agent SDK is not yet available for Go, so a Go project cannot build on it for now. Go developers work with the Claude API Go SDK instead, installed with `go get github.com/anthropics/anthropic-sdk-go/v2`. That library supports the Claude API itself, and it also supports tool use through `BetaToolRunner`, a feature that is in beta.